**When Claude Code can't list `managed-settings.d/`**

A `managed-settings.d/` directory, where managed settings drop-in files live, may be present on the machine while its contents can't be listed. Claude Code treats that differently from a policy document that fails to parse as a JSON object, so the parse error isn't shown. What appears is `Managed settings drop-in directory could not be read:` with the underlying error printed after it.